**Getting a hard ceiling on cost or latency in a Claude agent loop**

A firm bound on agentic work with a model such as Claude Opus 5.6 takes two Messages API settings. One supplies a target that Claude paces itself against, and that is `task_budget` in `output_config` (beta, supported models, header `task-budgets-2026-03-13`). It is only advisory. The other actually halts runaway generation by cutting the response off, and that is `max_tokens`, which should be given a reasonable value. A response that hit this enforced output limit comes back truncated and reports `stop_reason: "max_tokens"`.